**Code review: a hard-coded button in an MCP App for Claude**

A developer building an MCP App, an interactive UI shown inside a Claude conversation, submitted this rule for a "Save" button:

```css
.button {
  background: #141413;
  color: #FFFFFF;
  font-weight: 600;
  border-radius: 8px;
}
```

**Comment 1: These literals copy token values.** The host client hands MCP Apps a set of CSS custom properties automatically, covering color, typography, radius, border width, and shadow. Referencing them is how an interface comes to feel native to Claude. `#141413` and `#FFFFFF` are the light-mode values of `color-background-inverse` and `color-text-inverse`. The color tokens adapt to light and dark mode automatically, while these literals stay fixed.

**Comment 2: The radius has a name.** Claude's radius scale for MCP Apps contains six tokens: `border-radius-xs` at 4px, `border-radius-sm` at 6px, `border-radius-md` at 8px, `border-radius-lg` at 10px, `border-radius-xl` at 12px, and `border-radius-full` at 9999px. The submitted `8px` corresponds to `border-radius-md`.

**Comment 3: Mind the syntax.** A token is read through `var()`, with a double dash before its name, as in `var(--border-radius-md)`.

**Requested change:**

```css
.button {
  background: var(--color-background-inverse);
  color: var(--color-text-inverse);
  font-weight: var(--font-weight-semibold);
  border-radius: var(--border-radius-md);
}
```

This version matches the button pattern in Claude's MCP App design guidelines. The inverse background is paired with the inverse text color, and `font-weight-semibold` replaces the literal `600`.